Charts, tables and pictures often carry the key information in a research paper or a slide handout saved as a PDF. Sending such a file to Claude makes those elements readable to it along with the running text. The Claude Platform feature under which Claude accepts a PDF and reads all four kinds of content is named PDF support.